**`limit` in the Claude Code Usage Report**

`limit` is an optional query parameter of the Claude API's Claude Code Usage Report, the beta endpoint `GET /v1/organizations/usage_report/claude_code`. It sets how many usage records come back on each page of results. When it is omitted, a page holds 20 records. Accepted values run from a minimum of 1 to a maximum of 1000.

```bash
curl -G https://api.anthropic.com/v1/organizations/usage_report/claude_code \
    -H 'anthropic-version: 2026-10-21' \
    -H "Authorization: Bearer $ANTHROPIC_API_KEY" \
    -d 'starting_at=2026-07-01' \
    -d 'limit=100'
```